Healthcare developers checking which API features Anthropic counts as HIPAA-ready will find three named: structured outputs, web search, and prompt caching. The list is not fixed, since Anthropic describes coverage as expanding over time. These three belong to the HIPAA-ready feature set of the Messages API, which is part of the Claude Platform.